For a member's skill or plugin to reach an entire Claude Enterprise organization, the member submits it to the organization library. Whether that submission is blocked ("Off"), held for approval ("Requires review"), or allowed through without review ("Open") depends on one setting, named Publishing. An organization that never picked among the three is running on a default that varies between organizations, so it is worth looking up the current Publishing value instead of assuming one.